**Pre-flight checklist: five checks before querying Claude usage and cost reports**

The Usage and Cost Analytics API reports an organization's Claude token counts and costs. Work through this list before sending the first request.

- [ ] **A credential exists.** Which one is needed depends on the organization type and the platform. Individual accounts have none at all. With no access, stop here and estimate the cost profile by reading the application's request-building code.
- [ ] **The traffic is visible to the reports.** Amazon Bedrock, Vertex AI and Microsoft Foundry are absent from the platforms that the API's documentation page lists, so coverage cannot be assumed for code that targets them. Ask whether that traffic appears in an organization whose reports you can read. If it does not, use the `usage` objects the application logged or the cloud platform's own billing view.
- [ ] **Every region is listed.** On Claude Platform on AWS, one request covers the workspaces of a single region. Write down each region the code uses, plan one query for each, and add up the results.
- [ ] **The plan type is known.** For a seat-based Claude Enterprise plan, `GET /v1/organizations/analytics/usage` and `GET /v1/organizations/analytics/cost` both reflect usage credits and nothing else.
- [ ] **The query rules are understood.** The API has date limits, pages its rows, and has rules for empty results. All three shape how a query is written and how its answer is interpreted.

No token budget needs approval for this work. The requests read reports without calling a model, so they consume no tokens. When the checks pass, the measured numbers take precedence over any estimate.